Trusting a tool because it's called `crm_search` or typed `"third_party"` is unsafe in an Inference hooks AI security server (Claude Enterprise only): a different tool can present identical values. The server's address (scheme, host, non-default port; possibly private or `localhost`) appears in `origin`, and its absence means unknown rather than safe. Confirmation requires that Anthropic connects to that server itself, which `verified_origin` records as `true`; `false` merely means unconfirmed. In Python, for a `tool_info` object `info`:

```python
confirmed = (info.get("origin") == "https://mcp.crm.example.com"
             and info.get("verified_origin") is True)
```